# Decision guide: server mode or an interactive session for Claude Code Remote Control

Remote Control lets claude.ai/code or the Claude mobile app drive a Claude Code session that runs on your own machine. It is available on Pro, Max, Ultra, Team, and Enterprise plans, not with API keys, and on Team and Enterprise an Owner must enable it first. You can run a server with `claude remote-control` (server mode) or run `/remote-control` in an interactive session. Three questions help you choose.

**How many remote sessions do you need at once?** A Claude Code instance outside server mode supports one remote session at a time. Several concurrent sessions from a single process call for server mode.

**What should happen when the network is down for a long time?** Suppose the machine is awake but offline:

| Mode | Behavior | Your next step |
| :- | :- | :- |
| Server mode | Claude Code gives up after roughly 10 minutes, and the `claude remote-control` process exits | Restart the server |
| Interactive, no failure shown | Claude Code retries and reconnects by itself when the network returns | Keep working locally |
| Interactive, terminal shows a Remote Control failure | The link needs your attention | Wait for the network, then follow the steps to reconnect after a failure |

**Will you turn on fast mode remotely?** From mobile or web, `/fast` accepts its value as an argument. For a session running in server mode or the Desktop app, though, use the **Fast mode** switch in the model menu at claude.ai/code in place of `/fast on`. That switch needs the session to run Claude Code v2.1.340 or later. It takes effect immediately, so look at the cost of fast mode before flipping it.